Does every summary written by application code cause a thinking failure on Claude Fable 5.1? No: the failure needs older thinking blocks to be present in the request. If no previous turns are retained, none of the earlier reasoning reaches the Claude API, and the thinking generated afterward is valid. The arrangement that achieves this sends nothing but your summary plus the next instruction, merged into a single user message. That way the preserved-thinking prefix check, which matches returned thinking to its original conversation, finds no earlier block to fail.